Requests through a Claude Enterprise MCP tunnel install stop succeeding the moment the certificate authority (CA) that the install uses is revoked. Service on that install returns when you replace the CA, or when someone with the Owner or Primary Owner role adds the same CA back. This is the effect of CA revocation, and it reaches every install that still relies on the revoked CA.